**`reason` values under `not_checked` (Inference hooks file frames)**

`not_checked` is the `sensitivity_labels.type` used when Anthropic didn't read an upload's Microsoft Purview labels or didn't finish. It reaches the AI security server in a file frame, the upload request of Inference hooks (Claude Enterprise; file checks in beta). Its named reasons are these:

- `not_supported`: the upload route doesn't read labels.
- `time_limit`: the read ran out of time. Anthropic waits 1 second for labels.
- `failed`: the read failed, Anthropic skipped it, or Anthropic couldn't rely on the answer.

`null` is used when no other reason fits.